Thinking block clearing lets a Claude API developer depart from a model's default handling of thinking blocks from previous assistant turns. Those defaults differ by model: the API keeps the blocks on Claude Opus 4.5, for instance, and strips them on Claude Haiku 4.5. The feature is not limited to removal, despite its name. It overrides the default in either direction, whether the model normally keeps the blocks or normally strips them.